Users who want to ask Claude questions about apps on the Internet Computer (ICP), or have it carry out actions across those apps, can do so with their Internet Identity. The link between Claude on one side, and ICP applications and Cloud Engines on the other, is provided by ICP MCP. On the Claude marketplace, it appears under the listing name Internet Computer.